Claude Duet (research preview) works from a person's context, so setup includes a check of what it knows. Once tools are connected, the person asks questions such as "What do you know about me and my work?" or "Based on my last few weeks of work, what do you think my priorities are?" The person then corrects what is wrong in Claude Duet's answers or fills in gaps that might help it going forward.